Santiago, a mobile app developer, checks how much Claude Code he has been using and sees several warnings. He wants to know where each one comes from and how to act on them without tracking down every cause by hand.

The command he ran is `/usage`, and Claude Code 2.1.305 improved its warnings. Each warning is now a one-line fix that names its source, so Santiago can see what produced it. Pressing `f` applies the fixes.

The steps are short: run `/usage` in a session, read the one-line fixes, and press `f`. He will meet the same fixes in two other places, VS Code and the `/doctor` command, so a colleague who works in the editor sees them too.